**I restored the geography setting. Anything else to do?**

*Our Managed Agents session with async tools emitted `model_request_failed_error`. The text said nothing about location, but a colleague guessed it was the inference geography we'd taken off the workspace's allowed set. We've put it back. Are we done?*

One step remains: send a message to the session. For this cause, the fix in Claude Managed Agents (beta) is to allow the geography again and then send a message. Your colleague's guess is plausible, because the error's message doesn't name the geography even when a disallowed inference geography is the reason. It isn't proof, though. Other failed model requests use the same error type, including the Messages API refusing async tools for the thread's model or your organization.